**Avoiding prose parsing when Claude reports image locations**

When Claude describes where elements are in ordinary sentences, the calling code has to dig the numbers out of the text before it can draw or crop anything. A developer can skip that step by declaring the desired JSON shape, for instance an object in which every detected element carries a four-number array ordered `[x1, y1, x2, y2]`. The Claude API feature for defining such a schema is structured outputs, and it yields coordinates that a program can read directly.